Usage on a video-course platform's debugging agent swings widely from day to day, although users type messages of about the same length. The developer budgeted a fixed amount for letting Claude request shell commands and can't explain the spikes.

Only the Claude bash tool's definition is fixed per model: 325 input tokens on Claude 4.7 and later models and Claude Mythos Preview, or 244 on Claude 4.6 and earlier, plus the per-model tool use system prompt. The variable part is what the application returns to Claude in `tool_result` blocks. Additional tokens are consumed by:

- command output, from both stdout and stderr
- error messages
- large file contents

A day when the agent prints big log files or hits long failures therefore uses more tokens. The platform can limit this by truncating large outputs in its own code, which it must do anyway because the API rejects oversized requests.